`copyPages` is the pdf-lib method used to merge PDFs in JavaScript. It is called on a new document made with `PDFDocument.create()` and takes a loaded PDF plus a list of page indices. `pdf1.getPageIndices()` selects all pages, and an array such as `[0, 2, 4]` selects only those pages. Each copied page is then added with `mergedPdf.addPage(page)` before saving. The PDF skill reference in anthropics/skills shows both forms:

```javascript
import { PDFDocument } from 'pdf-lib';
import fs from 'fs';

async function mergePDFs() {
    const mergedPdf = await PDFDocument.create();

    const pdf1 = await PDFDocument.load(fs.readFileSync('doc1.pdf'));
    const pdf2 = await PDFDocument.load(fs.readFileSync('doc2.pdf'));

    const pdf1Pages = await mergedPdf.copyPages(pdf1, pdf1.getPageIndices());
    pdf1Pages.forEach(page => mergedPdf.addPage(page));

    const pdf2Pages = await mergedPdf.copyPages(pdf2, [0, 2, 4]);
    pdf2Pages.forEach(page => mergedPdf.addPage(page));

    const mergedPdfBytes = await mergedPdf.save();
    fs.writeFileSync('merged.pdf', mergedPdfBytes);
}
```